**Decision guide: should Claude grade your eval?**

An eval runs a set of test questions through a model and scores the outputs. In model-based grading, Claude does the scoring that a person would otherwise do. The four questions below draw on the guidance in the Claude Cookbook recipe "Building evals" (March 3, 2024).

**Is manual grading wearing you down?** If someone has to read every output each time the eval runs, and the eval holds dozens, hundreds or thousands of questions, you have the problem that model-based grading addresses. Claude takes over the repeated reading and judging.

**Could a different question format automate the grading?** Clever design is often all that separates a manual eval from an automatable one. Look for a way to structure the questions so that grading runs automatically. Turning questions into multiple choice is a common tactic. The condition is that the restructured questions stay true to the task, so a format that changes what you are measuring does not qualify.

**Does the eval resemble real use?** Whichever grader you pick, make the eval specific to your task whenever possible. The mix of questions, and the mix of easy and hard ones, should roughly match the real-life distribution. If your assistant mostly fields scheduling requests, for example, the eval should mostly contain scheduling requests.

**Has the grader been tried on this task?** Trying is the only way to learn whether a model-based grader handles your task well. Run it, then read some samples of its grading to judge whether the task is a good candidate. Make the decision after that reading.